**Which languages are in the dropdown of the Zoom plugin's React captions example, and what happens when someone picks one?**

The `<select>` in the `LiveTranscription` component (Zoom Video SDK for Web) sets the language the user is speaking. After a blank "Select Language" option, it offers six values from the `LiveTranscriptionLanguage` enum: English, Spanish, French, German, Chinese and Japanese. On change, the handler casts the selected value to the enum type, saves it in the `speakingLanguage` state, and passes it to the transcription client:

```typescript
const handleLanguageChange = async (e: React.ChangeEvent<HTMLSelectElement>) => {
  const language = e.target.value as LiveTranscriptionLanguage;
  setSpeakingLanguage(language);
  await transcriptionClient.setSpeakingLanguage(language);
};
```